Builds keep breaking overnight, and a release manager spends each morning reading logs to work out what failed and why. He wonders whether an agent could do that first pass.

The Observability Agent, recipe 02 of the Claude Agent SDK cookbook in Anthropic's claude-cookbooks repository, covers this kind of work. Its real-time monitoring includes analysis of CI/CD pipelines (the automated build and deployment runs) and failure detection. For incident response, it covers automated root cause analysis. It also covers production workflow automation, going from monitoring to actionable insights. The agent reaches his repositories through the Model Context Protocol (MCP), using the Git MCP Server and the GitHub MCP Server. To try it, he opens `02_The_observability_agent.ipynb`, which requires a GitHub Personal Access Token in `.env` and Docker running on his machine.